**An upgrade step that cannot be undone**

Permanent file loss is possible during an upgrade of self-hosted Claude Managed Agents on Kubernetes, depending on the release being left behind. Picture a team that deleted sessions yet still relies on output those agents wrote to `/workspace`. If their installed version is one of the earlier releases that hold on to such storage, upgrading erases it for good. Copying out the wanted files comes first in that case. The storage at risk is the volumes of deleted sessions.